During an onboarding call, a customer who is evaluating Zoom through a reseller asks about their test period. The onboarding specialist has the customer's Zoom account number on screen but no identifier for the trial itself, and wonders whether the lookup can still be made.

It can. The Zoom Commerce API operation `getTrialDetails` gets trial details for an end customer by their Zoom account number or by the trial ID, so either identifier will do. The request is a GET whose path ends in the `{trialReferenceId}` placeholder:

```
GET https://api.zoom.us/v2/commerce/trials/{trialReferenceId}
```

For all of a partner's trial subscriptions, the operation is `getAllTrialSubscriptions` at `GET /commerce/trials`. The Zoom plugin in anthropics/knowledge-work-plugins records both in its Commerce reference, `commerce.md`, which tells implementers to check the Zoom API Hub operation page for the exact scopes first.